**View details** is the control on a failed message in Claude Desktop on 3P that reveals Google's response when the app is connected to Claude Models on Google Cloud (Anthropic managed). That service is the Claude API, operated by Anthropic and billed through Google Cloud. The response that **View details** shows is one starting point for troubleshooting a broken connection. An administrator can also work from the error that **Test connection** returns or from an error that appears while a user signs in, and then match it to known cases such as HTTP 400, 401, 403 or 404.